Fifteen tries per task (five attempts in each of three runs), 134 repository coding tasks, and a pass-or-fail grade from tests the agent never sees make up the design of Anthropic's subagent benchmark, which ran from October 21 to 23, 2026. Its results for Claude Opus 5.5 orchestrating Claude Haiku 5.5 describe one configuration only, with one predefined agent as the subagent, no inline agents and no dynamic workflows. The delegation itself was handled by the multiagent orchestration that Claude Managed Agents provides, under the type name `multiagent_20261001`.